An existing setup token changes the order of work for a Claude Enterprise MCP tunnel that will use "Your own CA" or "Your own server certificate". A setup token is the Owner's token that lets the stack's setup component add a certificate authority (CA) to the tunnel. If the tunnel has one and you're supplying your own certificates, revoke it and check the tunnel's CAs first. Then begin setting up the certificates, and skip the revocation step when the install steps reach it later.